"Quick Probes" is step 6 of the Video SDK Web runbook in the Zoom plugin, a partner-built Claude plugin in Anthropic's knowledge-work-plugins repository. It lists three tests for a Zoom Video SDK Web app:

- Token issuance and the join flow succeed once end-to-end.
- Audio/video publish-subscribe operations complete with the expected callbacks.
- Leave/rejoin works without leaked listener or stream state.